**`ListenerContext` in the Claude Agent SDK email-agent demo**

`ListenerContext` is the object that the email-agent demo (anthropics/claude-agent-sdk-demos, TypeScript) passes to a listener's handler so it can act. Its methods are:

- `notify(message, options)`: show a notification to the user
- `archiveEmail(emailId)`
- `starEmail(emailId)` and `unstarEmail(emailId)`
- `markAsRead(emailId)` and `markAsUnread(emailId)`
- `addLabel(emailId, label)` and `removeLabel(emailId, label)`: change Gmail labels
- `callAgent<T>(options)`: call Claude with a prompt and get a structured response

The demo's examples supply `email.messageId` for `emailId`:

```typescript
await context.starEmail(email.messageId);
```